**`*anthropic.Error` in Go compared with the per-status classes**

`*anthropic.Error` is the only error type in the Anthropic Go SDK, used for every HTTP status, so Go code checks `StatusCode` to tell a `402` from a `403`. Other languages have a class per status, and each class covers all errors with that status, including those from linked billing (Claude Platform OAuth, beta).

| Language | `402` | `403` |
| --- | --- | --- |
| Base name | `PaymentRequiredError` | `PermissionDeniedError` |
| Ruby | `Anthropic::Errors::PaymentRequiredError` | `Anthropic::Errors::PermissionDeniedError` |
| Java, PHP | `PaymentRequiredException` | `PermissionDeniedException` |
| C# | `AnthropicPaymentRequiredException` | `AnthropicForbiddenException` |